**Service accounts are pure identities**

A Claude API service account, the named non-human identity that the beta API returns as a `BetaServiceAccount` object, is a pure identity: it consists of a name and an organization. Authorization does not live on the service account itself. It lives on whatever references the account, namely federation rules. Someone asking what a given service account is authorized for should therefore look at the federation rules that point to it.